A prompt typed in Claude Code agent view can start under one of your custom subagents without your intending it. This happens when the first word equals a subagent's name: the word is not treated as plain text, and that subagent becomes the session's main agent. Opening with another word prevents it. To choose a subagent deliberately, mention it at any position as `@<agent-name>`. The same symbol picks where the session runs, through `@<repo>`, though a subagent wins over a sibling repository that shares its name. The `claude agents` screen is in research preview.